**My plan after compacting with Claude: tidy up the recent turns a little, then append the summary at the end near the new question. Sound right?**

Both steps are wrong for keep-tail compaction, the Claude API beta (header `compact-2026-09-04`) that retains recent turns after a summary. The next request is built in this sequence:

1. The compaction block the API returned.
2. The kept turns, exactly as they stand in your history, with thinking blocks included.
3. The new `user` message.

Skip the tidying and resend the kept turns unmodified. If you send thinking blocks back on a model with preserved thinking, that thinking stays valid only while the conditions for kept thinking hold. One condition limits where the cut can fall, and a cut between a reply and the next `user` message satisfies it.